**Message events and block events: the two layers of Claude API streaming**

Events in a Claude API stream describe two different things. Some describe the message as a whole, and others describe a content block, which is one unit of the response such as a run of text or a `tool_use` request. Three event types belong to each layer.

The message layer frames the response. `message_start` is sent exactly once, at the beginning, and holds metadata about the message. `message_stop` is sent exactly once, at the end, and means the message is complete. `message_delta` reports message-level updates: the `stop_reason`, which says why generation ended, and usage information, which an application can use to track tokens.

The block layer carries the content itself. `content_block_start` announces that a new block is beginning. `content_block_delta` then arrives for each token or chunk, adding an increment to that block. `content_block_stop` marks the block as finished. A response containing a text block and a `tool_use` block goes through this start, delta and stop cycle for each of them.

The raw event iterator in the Python SDK makes both layers visible:

```python
for event in client.messages.create(
    model="claude-opus-5-6",
    max_tokens=64000,
    messages=[{"role": "user", "content": "Name three rivers"}],
    stream=True,
):
    print(event.type)
```

When reading such a log, the prefix of each name identifies its layer: `message_` names concern the whole response, and `content_block_` names concern one piece of it.